A farming cooperative's developer gave every "something is missing" record the same identifier, the control name plus a timestamp, and then hit cases with no timestamp to use.

These records are placeholders in the daily Security posture check on the Compliance API. A placeholder stands in for what the Activity Feed store or the Security posture endpoint's response lacks, and it lives apart from stored activities. Two kinds exist, named by their row in the check's decision table:

| Rows | Situation | Key |
| --- | --- | --- |
| 10 | The response shows an `attestation`; no activity is stored, or all are older than `attested_at` | Control and `attested_at` |
| 9, 11, 15 | Other gaps, such as a `failed` status with `current_value` `null` (row 11) | Control alone |

The fix is to store the kind with each record and build its key accordingly.